Every evening, an escape-room company generates puzzle storylines with `claude-sonnet-5-5` and saves the finished text. Its developer estimates cost from the length of the saved story, and the estimate sometimes falls short of the real charge. The requests are non-streaming, and a second model takes over on refusals.

That takeover is server-side fallback, a beta feature of the Claude API (header `server-side-fallback-2026-07-01`). When the first model begins writing and declines partway through, a non-streaming response leaves its partial output out. The omitted text is still billed, at the rates of the model that wrote it.

The length of the visible story therefore understates the spend. The top-level `usage` does too, because it describes only the attempt that produced the returned message. The developer should read the declined attempt's `output_tokens` from its entry in `usage.iterations` and include them in the cost.